`python.analysis.typeCheckingMode` is the VS Code setting to change for type errors to show up in code written against the Anthropic Python SDK. Set it to `basic` to help catch bugs earlier. The editor has types to check because the SDK defines nested request parameters as `TypedDict`s and responses as Pydantic models. Those same types supply auto-complete and documentation in the editor for requests and responses.